On her first day contributing to an open-source project, a bootcamp graduate opens the folder of automated checks and wants a map: which file does what, and how big each one is.

She is looking at the `tests/` directory of the Browser Use Demo in Anthropic's claude-quickstarts repository. According to its README, the directory holds four files. `conftest.py` contains the shared fixtures and mocks, meaning reusable test setup and stand-ins for real components. `test_message_renderer.py` tests the `MessageRenderer` class, with about 300 test cases. `test_streamlit_helpers.py` tests the helper functions, with about 150 test cases. `test_integration.py` holds the end-to-end integration tests, about 50 test cases.

All three counts are the README's approximations. By those figures the `MessageRenderer` file is the largest, and setup that several files share is found in `conftest.py`.